**Q: I signed up for the Claude Console on my own and want to try the Admin API. Why can't I make an admin key?**

Individual Console accounts can't create an Admin API key. The Admin API manages members, invites and workspaces of an organization, and to use it you first have to set up an organization. Once that exists, there's a second requirement: creating a Console Admin API key takes the admin role in that Claude Console organization. So there are two things to check when key creation isn't available to you. Confirm that you're working in an organization and not an individual account, then confirm that your role in that organization is admin.